# Questions and answers: typed errors and typed data in the Claude TypeScript SDK

**Can I detect a rate limit by searching the error text for "rate"?**
No. With `@anthropic-ai/sdk`, never check error messages by string matching. The SDK throws typed exception classes, and `instanceof` tells them apart.

**Which class means what?**
`Anthropic.BadRequestError` signals a bad request. `Anthropic.AuthenticationError` means that the API key is invalid. `Anthropic.RateLimitError` means that you were rate limited and should retry later.

**What do the classes have in common?**
Each one extends `Anthropic.APIError`, the base class, which has a typed `status` field.

**Does the order of the checks matter?**
It does. Test from most specific to least specific and keep `Anthropic.APIError` for the end. Since the specific classes are subclasses, a base-class test placed first would match all of them.

```typescript
import Anthropic from "@anthropic-ai/sdk";

function describeFailure(error: unknown): string {
  if (error instanceof Anthropic.BadRequestError) {
    return `Bad request: ${error.message}`;
  } else if (error instanceof Anthropic.AuthenticationError) {
    return "Invalid API key";
  } else if (error instanceof Anthropic.RateLimitError) {
    return "Rate limited - retry later";
  } else if (error instanceof Anthropic.APIError) {
    return `API error ${error.status}: ${error.message}`;
  }
  throw error;
}
```

**May I still print `error.message`?**
Yes. The function above includes it in its output. The rule concerns branching: the class decides the path, and the text is only displayed.

**Should I also rely on the SDK for request and response types?**
Yes. Use `Anthropic.MessageParam` for an entry in the `messages` array, `Anthropic.Message` for a response, `Anthropic.Tool` for a tool, and the other SDK types for the remaining Claude API data structures. Writing your own equivalent interfaces, such as a hand-made `ChatMessage`, is discouraged.